Project tagging is a beta feature that ties Claude Enterprise spend to an organization's own accounting codes. Each project tag is a label on a claude.ai project, made of a category and a code, such as `cost_code` set to `CC-4410`. Once projects carry these labels, reports group Claude Enterprise usage and cost by project tag. A finance team can then see which cost center each project's spend belongs to, expressed in codes that the organization already uses.